Priya runs the backend for a small logistics company, and a contractor who set up their tunnel has just finished his engagement. She wants the credential that the tunnel's connector uses to be replaced with a new one, without building the tunnel again from scratch.

The Claude API has a call for this in its Tunnels API: Rotate Tunnel Token, at `POST /v1/tunnels/{tunnel_id}/rotate_token`. It rotates the tunnel's connector token and returns a fresh token value. Priya puts her tunnel's ID (`tnl_...`) in the path and sends the `anthropic-beta: mcp-tunnels-2026-06-22` header, which is required because the Tunnels API is in research preview and may change without a deprecation period.

After the call, the old token stops working for new connections, while established connections stay up. Any connector she restarts must use the new value.